"Claude Tag on-call: A new teammate in your incident channel" is the title of an Anthropic webinar that was scheduled for Oct 15, 2026, from 10:00 to 10:45 AM PT. Its subject was Claude Tag, which Anthropic describes as Claude in Slack as a teammate. The planned session was to open on an incident in a Slack channel, rewind to show how Claude did each step, and finish with a walkthrough of setup.